A helper script or draft that Claude wrote during a Claude Code session may not be permanent. If it was saved under the system temp location, the operating system can wipe it, for example at a restart, and Claude Code's retention sweep removes it along with the session's transcript. Running `claude purge` leaves it alone, since that command skips the temp directory. Files with this lifespan are in the session scratchpad, and anything worth saving should be moved into the project by asking Claude.